Kwame looks after a logistics firm's route-planning service. Its requests set their own token allowance for the model's thinking, and he wants to keep that arrangement when the service moves to another Claude model. He has to find out which models accept a caller-chosen allowance.

The thinking type he is using is 'enabled', which is extended thinking with a caller-set `budget_tokens`. In the Anthropic Terraform provider, the `anthropic_models` data source reports acceptance of this type at `items.capabilities.thinking.types.enabled`. Its read-only Boolean `supported` says whether a given model accepts it.

```hcl
data "anthropic_models" "current" {
  model_lifecycle = ["active"]
}

output "budgeted_thinking_models" {
  value = [
    for m in data.anthropic_models.current.items : m.id
    if m.capabilities.thinking.types.enabled.supported
  ]
}
```

The 'enabled' type is reported separately from 'adaptive', where the model decides whether and how much to think, so Kwame reads the `enabled` attribute specifically.